**Answers get worse deep into a session. Can the API help?**

*Our coding agent on the Claude API starts strong, but hours in, the output seems sloppier. I thought history length only mattered once you hit the limit.*

Length matters before the limit too: response quality degrades as a conversation grows. Compaction, a beta feature of the Claude API, addresses both concerns. It replaces older turns with a summary that Claude writes on the server, which has two effects. First, a long conversation or agent task stays inside the context window. Second, the active context stays small, which is the effect relevant to the decline you describe. You can trigger it yourself with compaction on demand, or have the API trigger it with compaction at a token threshold.